An internal tools developer at a fishing gear wholesaler archives Claude session transcripts at the end of each month. In March, every session from an automated weekly inventory recap is missing, and the event log shows no deletion that explains it.

A user probably removed the recurring job. Deleting a Cowork scheduled task or a Claude Code cloud scheduled task also deletes the sessions that its runs started. The Compliance API Activity Feed has no trace of it, because it does not record a user creating, editing, or deleting such a task. No Compliance API endpoint lists an organization's scheduled tasks of either kind.

Deleted remote sessions cannot be recovered, so transcripts worth keeping must be exported while the task exists. Cowork runs appear as remote sessions, and a session's `scheduled_task_id` field identifies the task that started it.